`inline-tools-2026-09-15` is a Claude API beta under which a `tool_addition` may carry a new definition for a tool whose name already exists. `tool_addition` is the append-only form for adding a tool mid-conversation. On preserved-thinking models, including Claude Fable 5.2 and Claude Mythos 5.2, rebuilding a same-name tool's description or schema invalidates earlier `thinking` blocks (a Tier 2, fixable break). This beta is the only append-only route for making that change while the conversation is running.